**Q: I keep doing the same chore by hand every week. Does Anthropic's Small Business plugin have anything that can learn it?**

Yes, the `build-agent` skill is meant for that. It lives at `small-business/skills/build-agent/SKILL.md` in the GitHub repository anthropics/knowledge-work-plugins, and it turns a task a business owner keeps doing by hand into a named, reusable skill. The owner can then trigger that skill by name or put it on a schedule. To get there, `build-agent` has Claude watch the task done once or listen to a description of it, work out what varies and what stays fixed, and write the skill with approval checkpoints in the right places. It then registers the skill with the plugin's router, which matches plain-English requests to skills, and shares it with the team.